**Configure webhook** sits beside **Sync automatically** on a synced plugin marketplace's page on claude.ai, and it is how you replace a GitLab webhook (GitLab configurations are in public beta):

1. Open the marketplace from **Marketplaces** in **Organization settings** and select **Configure webhook**.
2. Select **Remove webhook**. The dialog closes.
3. Select **Configure webhook** again, then **Enable webhook**. The dialog shows a new token, and the old token stops working.
4. In the GitLab project, go to **Settings > Webhooks**, delete the old webhook, and add a new one with the URL and token from the dialog.